Marketing qualified leads (MQLs) are leads meeting marketing qualification criteria, according to the performance-report skill in Anthropic's knowledge-work-plugins marketing plugin. Sales qualified leads (SQLs) are the MQLs that sales has accepted. The skill defines the MQL to SQL conversion rate as SQLs / MQLs and says it shows marketing-sales alignment and lead quality.